**A supplier went quiet past the due date on our RFQ. Does the supplier-quote-request skill in Claude for Manufacturing count that as a decline?**

No. Under Step 10 of the skill, a quiet supplier is logged as `no response`, never `declined`, and the sourcing event stays open until the buyer closes it or decides. For each supplier the skill tracks the due date, whether the email was sent (going by what the buyer reports), whether a response came, and a computed count of days past due. That tracker lives in the `## Sourcing events` block on the Open work page, or it is printed and marked as not saved. The skill also drafts chase emails, and those drafts carry nothing about the other suppliers' bids.